**Q: If my KMS key policy is wrong, when do I find out? This is for a Workspace on Claude Platform on AWS.**

You find out on the request that attaches the key. On Claude Platform on AWS, the key given in `external_key_id` is validated against the Workspace at the moment it is attached. A key-policy problem is therefore reported as an error on that same request, for example on a call to the beta Create Workspace endpoint (`POST /v1/organizations/workspaces`) that includes the field.

`external_key_id` identifies the Workspace's customer-managed encryption key (CMEK). On that platform the value for an AWS KMS key is the key's ARN, and setting it requires CMEK to be enabled for the organization.